**How do I restart the orchestrator without killing hooks mid-run?**

Start it with `--shutdown-drain-sec`. In Claude Code self-hosted environments (public beta, Team and Enterprise plans), the orchestrator runs your `spawn-runner` hook to start runners on demand. With this flag, it responds to `SIGTERM` by giving running hooks up to the number of seconds you set to finish. This command allows 70 seconds:

```bash
claude self-hosted-runner orchestrator \
  --environment-secret-file /etc/claude/environment-secret \
  --hooks-dir /etc/claude/hooks \
  --shutdown-drain-sec 70
```

Send a single `SIGTERM`, because a second one or any `SIGINT` ends the wait. The flag requires Claude Code v2.1.299 or later, and an older version exits at startup with `error: unknown flag --shutdown-drain-sec`.